**Q: Before I write outputs against it, what fields does each memory store have when it comes back from `anthropic_beta_bedrock_memory_stores`?**

Each entry in the `items` list of this Anthropic Terraform provider data source has seven read-only attributes: `archived_at`, `created_at`, `created_by_me`, `id`, `name`, `resource_arn` and `updated_at`. `created_by_me` is a Boolean and the other six are Strings. `name` is the human-readable name for the store, while `id` is its unique ID. Three attributes record times: creation, archiving and last change. Two can be null: `archived_at` for a store that hasn't been archived, and `resource_arn` for a store created without an ARN.

```hcl
data "anthropic_beta_bedrock_memory_stores" "stores" {}

output "store_names" {
  value = [for s in data.anthropic_beta_bedrock_memory_stores.stores.items : s.name]
}
```